**Add role**

"Add role" starts the creation of a custom role on a Claude Enterprise plan. The button is in Organization settings > Roles. After clicking it, enter a name such as "Developer," "Standard Access," or "Restricted," and select the groups to assign. Then configure capabilities, permissions, connectors, and models, and click "Save role." Owners, Primary Owners, and custom roles with the Identity & Access permission set to "Can manage" can manage custom roles on that page.